**Worked example: logging a local recording from start to saved file**

Suppose a developer writes a Windows app on the Zoom Meeting SDK and wants console output at each stage of a recording. The local recording guide in the partner-built Zoom plugin (anthropics/knowledge-work-plugins) supplies the pieces. According to that guide, local recording comes from `IMeetingRecordingController` and stores meeting video and audio on the local disk in MP4 format.

The app needs three headers: `<meeting_service_interface.h>`, `<meeting_service_components/meeting_recording_interface.h>` and `<meeting_service_components/meeting_participants_ctrl_interface.h>`.

While the recording runs, its state is reported to `onRecordingStatus(RecordingStatus status)`. The example listener, `MeetingRecordingCtrlEventListener`, prints "Recording started" for `Recording_Start`, "Recording paused" for `Recording_Pause`, "Recording connecting..." for `Recording_Connecting` and "Recording stopped" for `Recording_Stop`. For `Recording_DiskFull` it writes "Recording stopped - disk full!" to the error stream. Cloud status never appears here, because it has its own callback, `onCloudRecordingStatus(RecordingStatus status)`.

Two more callbacks track conversion to MP4, one for progress and one for completion:

```cpp
void MeetingRecordingCtrlEventListener::onRecording2MP4Processing(int iPercentage) {
    std::cout << "Converting to MP4: " << iPercentage << "%" << std::endl;
}

void MeetingRecordingCtrlEventListener::onRecording2MP4Done(
    bool bsuccess,
    int iResult,
    const zchar_t* szPath
) {
    if (bsuccess) {
        std::wcout << L"Recording saved to: " << szPath << std::endl;
    } else {
        std::cerr << "Recording conversion failed with error: " << iResult << std::endl;
    }
}
```

If `iPercentage` arrives as 40, the console shows "Converting to MP4: 40%". When conversion succeeds, `bsuccess` is true and `szPath` holds the saved file's path. When it fails, the developer reads the error code from `iResult`.